Ravi inherits a plugin catalog from a colleague who left. One plugin has its own manifest, yet its catalog listing also declares commands, and Ravi can't tell which file is meant to be the authority on what the plugin contains.

The answer lies in `strict`, a boolean on each plugin entry in Claude Code's `marketplace.json`, the file that defines a marketplace. It sets whether the plugin's `plugin.json` manifest is the definitive source for the plugin's components. The default is `true`, so an entry that never mentions `strict` behaves as if it contained this line:

```json
"strict": true
```

The field matters when the fetched plugin has a `plugin.json` and the entry also declares a component field: `commands`, `agents`, `skills`, `hooks`, `outputStyles`, or `themes`. For a plugin with no `plugin.json`, the entry is the manifest regardless of `strict`.